Getting enterprises past the stage of experimenting with AI and into deployments with measurable business results was the purpose given for a global partnership made public on August 25, 2026. The two parties were Anthropic, which makes Claude, and Bain & Company. With the announcement, Bain became a member of the Claude Partner Network, and the two firms said they would work together on client engagements.